The `evaluation` field of a Claude Managed Agents tool-use event (`agent.tool_use`, `agent.mcp_tool_use` or `agent.custom_tool_use`) carries a `type` and a `reason_code`, and both are worth logging for audit. Client code should tolerate values it has never seen in either one. The approach is to branch on the known values and let unknown ones pass through. Logging the whole object in TypeScript keeps whatever the server sent:

```ts
console.log(event.id, event.evaluation)
```